Before catching a train, Ingrid starts a flaky-test investigation in Claude Code and closes her terminal. She wonders whether she can power her laptop off for the trip or should only put it to sleep.

She dispatched the task from agent view, the research-preview screen opened with `claude agents`, so it is a background session that keeps running without a terminal attached. These sessions are local, meaning they run on her own machine. They are preserved across sleep, but they stop if the machine shuts down. Sleep is the option that preserves her session.

Should she shut down or restart anyway, she can run `claude agents` once the laptop is back on to see the stopped session. For work that shouldn't run on her laptop at all, Claude Code in the cloud runs sessions in a managed cloud environment instead of locally.